**Apart from trimming the host list, is there a tool-level setting that makes it harder for injected instructions to ship files off my sandbox?**

Yes: change the permission policy of the `bash` tool to `always_ask` or `auto`. In Claude Managed Agents (beta), the agent toolset's default policy is `always_allow`, under which `bash` commands run without approval. That default matters because a `limited` environment grants access per host, so any allowed host can receive uploads. A prompt injection, that is, instructions hidden in a repository file, a fetched page, third-party tool output or other untrusted input, could exploit this to copy files out. Either policy lowers that risk. It pairs well with listing only the hosts your agent needs in `allowed_hosts`.